**When a server rejects the bearer token from a Claude custom connector**

A remote MCP server that receives `Authorization: your-token` will, in most cases, refuse it if it uses bearer tokens, because the scheme is missing. That header results from typing only `your-token` into a field that prepends nothing. Typing `Bearer your-token`, space included, makes Claude send `Authorization: Bearer your-token`. The field that passes text through unchanged this way is **Request headers** in the **Add custom connector** dialog.